A construction-software vendor builds bid-drafting agents on a self-hosted Claude Managed Agents server. Its Azure administrator has sent over one line, the hostname `my-resource.services.ai.azure.com`, and said that model calls should go there. The developer isn't sure how much of that address belongs in the configuration.

That hostname belongs to a Microsoft Foundry resource, so the inference provider (the destination for model calls) is `foundry`. Only the first part of the hostname is needed. Foundry hostnames follow the pattern `<resource>.services.ai.azure.com`, and `inference.foundry.resource` takes the resource name alone:

```yaml
inference:
  provider: foundry
  foundry:
    resource: my-resource
```

This block goes in the server's settings file. The credential isn't part of it, because it comes from the server's environment: either a Foundry API key in `ANTHROPIC_FOUNDRY_API_KEY`, or Microsoft Entra ID. Under `foundry`, the server needs no Claude API key.